Marcus is writing the sidebar of a Model Context Protocol (MCP) client and wants one helper that picks a label for everything a server lists. His draft reads: show `title` if present, otherwise show `name`. It works for resource templates, and he plans to reuse it for tools unchanged.

MCP schema version 2026-07-28 makes that draft correct for a `ResourceTemplate`, where `name` is the display fallback when the human-readable `title` is missing. Tools are the exception. For a `Tool` without a `title`, `annotations.title` should be given precedence over `name` if it is present.

His helper therefore needs a branch. For a template, the order is `title`, then `name`. For a `Tool`, the order is `title`, then `annotations.title`, and `name` only when neither of the others exists.